Blank Metal, an AI-native engineering firm founded in 2025 with a team of 30, has an ongoing routine for keeping up with Claude releases. In a customer Q&A with Anthropic, Chief Revenue Officer Elli Rader described Claude updates as "coming almost weekly." Rader said the team is constantly learning what is new, rolling it into the firm's training and its builds, and testing almost all of it on Shippy, the company's internal platform.